**Q: I sent a plugin to Anthropic's directory and now I've changed my mind. Is it too late to pull it back?**

No. You can take back a plugin submission at any stage. Go to the developer portal at claude.ai/directory/manage, open the plugin from **Submissions**, and look for the control that matches how far it got:

- **Delete draft** appears for a draft you haven't submitted.
- **Withdraw submission** appears for a submission that is in review and was never published.
- **Delist plugin** appears for a plugin that is already live in the directory.

The control changes with the stage, so a live plugin is delisted rather than withdrawn. Delisting is a request to stop listing the plugin, and it can take time to reach every Claude app.